Halfway through a long terminal session, Jun realizes he is about to leave for the afternoon and doesn't want Claude Code to summarize the conversation while he's gone. Quitting to edit a file and restarting seems like too much trouble.

He can change it from inside the session. Running `/config` shows an **Idle compaction** row, which turns on or off the feature that compacts a long conversation you've stepped away from. Claude Code saves the choice to his user settings, `~/.claude/settings.json`, and it applies right away. Since it is saved, he uses the same row to switch the feature back on later.

The row requires Claude Code v2.1.302 or later. It may also be missing when managed settings, the `--settings` flag, or a project or local settings file sets `idleCompaction`.